The Adaption plugin for Claude can import datasets from three places: Hugging Face, Kaggle and Google Sheets. After import, a dataset can be adapted with Adaption's processing pipeline, and the user can review quality evaluations for it. These steps happen in a conversation with Claude, which acts on the user's connected Adaption account.